Amara maintains an open-source charting library on GitHub and, at her day job, reviews merge requests on GitLab. After checking a contribution in her terminal, she retypes each problem into the web page so the author can see it.

Claude Code can post those problems for her. Its `/code-review` command looks for correctness bugs, and the `--comment` flag has Claude post the findings as part of the review. For pull request 1234 she types the flag first and the target after it:

```text
/code-review --comment 1234
```

The result depends on the platform. On a GitHub pull request, the findings appear as inline comments. On a GitLab merge request, they are posted together as a single note, so her colleagues there should look for one message.